`temperature`, along with `top_p` and `top_k`, can affect whether Claude output carries Anthropic's text watermark, the mark on text from supported Claude models. Setting just one of these sampling parameters to a non-default value is enough that the watermark might be absent. This holds on Claude Opus 4.6, Claude Sonnet 4.6, Claude Opus 4.5, Claude Sonnet 4.5, Claude Haiku 4.5, and Claude Opus 3 (model access on request). Developers who need the watermark on those models omit all three.